**Worked example: from a MuData file to a trained totalVI model**

A researcher has CITE-seq data, meaning RNA plus surface proteins, saved as `cite_seq.h5mu`. To analyze both modalities together, she follows `citeseq_totalvi.md`, the totalVI reference in the scvi-tools skill of the Bio-Research plugin, found in Anthropic's knowledge-work-plugins GitHub repository.

Because the file is in MuData format, she opens it with `md.read_h5mu()` and copies the modalities stored under the keys `'rna'` and `'protein'`:

```python
import mudata as md

mdata = md.read_h5mu("cite_seq.h5mu")
adata_rna = mdata['rna'].copy()
adata_protein = mdata['protein'].copy()
```

She merges the two into one AnnData object, `adata`, runs quality control, stores the raw RNA counts, selects highly variable genes and registers the object with `scvi.model.TOTALVI.setup_anndata`. Her next choice is the latent distribution. The reference uses `"normal"` and offers `"ln"`, which it labels log-normal, as the other option. She keeps `"normal"` and the `n_latent` value of 20:

```python
import scvi

model = scvi.model.TOTALVI(
    adata,
    n_latent=20,
    latent_distribution="normal"  # or "ln" for log-normal
)

model.train(
    max_epochs=200,
    early_stopping=True,
    batch_size=128
)
```

These settings cap training at 200 epochs, turn early stopping on and set the batch size to 128. When the run finishes, she checks the training as the reference does, by plotting the `elbo_train` entry of the model's history:

```python
model.history['elbo_train'].plot()
```